**Setting the `anthropic-workspace-id` header from the command line**

The `anthropic-workspace-id` header carries a workspace ID (`wrkspc_...`) on Claude API requests made with an API key scoped to the organization. The `ant` CLI offers two equivalent ways to fill it. One is the `ANTHROPIC_WORKSPACE_ID` environment variable, and the other is the global `--workspace-id` flag.

```bash
export ANTHROPIC_WORKSPACE_ID=wrkspc_...
ant beta:agents list
```

One exception needs care: on an Admin API command, the flag spelled `--workspace-id` is that command's own option, naming the workspace being managed.